Who a limit report concerns, how large the limit is and how much has been spent all appear in a single row: `actor`, `amount` and `period_to_date_spend`. The same row gives the billing `currency`, the `period` (daily, weekly or monthly), the `source` scope the limit was inherited from, and also `scope`, `auto_raise` and `spend_limit_id`. Such rows, typed `SpendSummary`, fill the `data` array of List Effective Spend Limits (`GET /v1/organizations/spend_limits/effective`) in the Claude API, an endpoint for Claude Enterprise organizations only and not for Claude Console.